**Side by side: one schema in JSON, YAML and Python**

JSON outputs, the Claude Platform feature that makes Claude's response follow a schema, are always requested through the field `output_config.format`. What changes between tools is who writes that field. The three versions below describe the same record, a `title` and an `author`.

*Raw Messages API.* A request to `https://api.anthropic.com/v1/messages` includes the field directly, with `type` set to `"json_schema"`:

```json
"output_config": {
  "format": {
    "type": "json_schema",
    "schema": {
      "type": "object",
      "properties": {"title": {"type": "string"}, "author": {"type": "string"}},
      "required": ["title", "author"],
      "additionalProperties": false
    }
  }
}
```

*The `ant` CLI.* The command `ant messages create` takes a YAML body, here through a heredoc. The body holds `model`, `max_tokens` and `messages`, with the format nested below `output_config`:

```bash
ant messages create <<'YAML'
model: claude-opus-5-6
max_tokens: 1024
messages:
  - role: user
    content: Extract the book. Everyone should read Middlemarch by George Eliot.
output_config:
  format:
    type: json_schema
    schema:
      type: object
      properties:
        title: {type: string}
        author: {type: string}
      required: [title, author]
      additionalProperties: false
YAML
```

*Python SDK.* No schema is written by hand. The recommended method, `client.messages.parse()`, accepts a Pydantic model as `output_format`:

```python
from pydantic import BaseModel
# ...

class Book(BaseModel):
    title: str
    author: str

client = Anthropic()

response = client.messages.parse(
    model="claude-opus-5-6",
    max_tokens=1024,
    messages=[{"role": "user", "content": "Extract the book. Everyone should read Middlemarch by George Eliot."}],
    output_format=Book,
)
print(response.parsed_output)
```

The two names in the Python case are easy to confuse. `output_format` is the argument that the developer passes to `parse()`, while `output_config.format` is what the SDK sends to the API after transforming the model's schema. The SDK also validates the response and puts the parsed model in `parsed_output`. With raw HTTP and the CLI, the caller reads the JSON from the response's text content block.